The token provider of the SDK client for Claude Models on Google Cloud (Anthropic managed) is a function or token source, passed at client creation, that returns an access token. The client asks it for a token on every request. Caching the token and refreshing it are your responsibility. The Go SDK behaves differently: its client takes an `oauth2.TokenSource` and caches the token until that token expires.